The Claude Enterprise MCP tunnel stack has two network requirements, DNS and outbound connections, and it needs no inbound firewall rules. Its connections to Anthropic all use TCP port 443. The tunnel client, `tunnel-client`, connects to `elm.relay.anthropic.com` and `maple.relay.anthropic.com`. The setup component, `setup`, connects to `api.anthropic.com`. The stack has other outbound destinations too, such as your MCP servers, but these three hostnames are the ones it uses to reach Anthropic.